**What happens to my Claude Code background sessions if I close the laptop lid, or if an auto-update lands mid-task?**

They survive both. The state of a background session, the kind you manage in agent view with `claude agents` (research preview), is kept on disk, so it persists through auto-updates and through restarts of the supervisor, the separate process that runs these sessions.

Sleep is handled as well. When the machine wakes, session processes resume and the supervisor reconnects to them; it doesn't count the gap as idle time. A session that was mid-response at sleep can come back unresponsive, and opening it makes the supervisor restart its process. A full shutdown is the limit: it still stops any running sessions.